Chronograph GP is a plugin listed in the Claude marketplace. Its listing describes it as portfolio monitoring, valuations and analytics for private capital GP teams, where GP stands for general partner. The plugin works against the team's own Chronograph data, so the reports and analyses that it produces are drawn from the portfolio information that the team has in Chronograph.